**Post-incident review: a paused export of Compliance API local sessions**

*Illustrative scenario.* A Claude Enterprise organization ran a job that walked `GET /v1/compliance/apps/sessions/local`, the Compliance API list of sessions run on users' machines. The job crashed on a Friday, saved its cursor, and resumed from it on Monday. A few sessions near the retention boundary were absent from the export.

**Why the resume raised no error.** A list cursor older than 24 hours is still accepted. It is, however, re-evaluated against the current retention boundary, so sessions whose oldest retained activity is about to age out can be skipped. A walk should finish within 24 hours of its first request.

**Where the boundary sits.** Anthropic holds local sessions for 6 years by default. A finite custom conversation retention period replaces that default, and organizations with HIPAA readiness enabled get 30 days. This organization had set a finite custom period. Remote (cloud) sessions, which Anthropic also holds, have no default period.

**Why the walk was slow.** The job never sent `limit`, so each response held at most the default of 100 results; the maximum is 500. Results arrive newest first by `created_at`, with ties in a fixed server-side order, and paging moves forward only.

**Actions.**

1. Send `limit=500`.
2. Pass each `next_page` value as the `page` parameter and stop when it is `null`. The response has no `has_more` field to check.
3. Discard a saved cursor once its walk is more than 24 hours old, and start again.
4. Replace repeated full walks with polling on `updated_at.gte`, which returns sessions whose last inference call (a Claude API call made by the client) is at or after the given time. It can be combined with the `created_at` filters and leaves ordering and pagination as they are.